# Worked example: finding out what is inside the Claude Managed Agents sandbox images

An engineer who runs self-hosted sandboxes for Claude Managed Agents wants to read the patches that Alpine applies to a GPL package in the sandbox image, and to see how each component is licensed.

She starts with the contents. A `sandboxes-vX.Y.Z` release publishes two multi-platform images (`linux/amd64`, `linux/arm64`) under `us-docker.pkg.dev/anthropic-public-registry/sandboxes/`, tagged with the release's version. `cma-dispatcher` is distroless and contains the dispatcher binary and a CA bundle only. `cma-sandbox` is the Alpine one, carrying `bash`, `curl`, `jq`, `fetch.sh`, `worker.sh` and the `ant` binary pinned in `image/Dockerfile` and named in the release notes.

In `cma-sandbox` she opens `/usr/share/doc/cma-sandbox/THIRD_PARTY_NOTICES`, which lists every Alpine package with its license and says where to find the code of the GPL and LGPL ones. Beside it, `licenses/` has the text of each license named, and `ant/` has the licenses of `ant`, Go and every module compiled into it.

The patches are in a third image, `cma-sandbox-source`, published under the same tag as the sandbox image. It holds files only (Alpine's build recipes and patches, plus the upstream archives they name), so she copies them out:

```sh
docker create --name cma-sandbox-source us-docker.pkg.dev/anthropic-public-registry/sandboxes/cma-sandbox-source:<version> -
docker cp cma-sandbox-source:/src . && docker rm cma-sandbox-source
```

For the dispatcher she looks in `/usr/share/doc/cma-dispatcher`, which holds the license of the `sandboxes/` directory and, under `third_party/`, the license of each Go module compiled into the binary. Everything under `sandboxes/` in the anthropics/anthropic-cli repository is Apache License 2.0. The directory is its own Go module (`sandboxes/go.mod`) and the dispatcher is a separate binary, so its dependencies stay out of the `ant` CLI's module.